Scheduled reminders, such as a prompt to do deep breathing at 10:00 PM, were what existing stress management apps could offer, according to project manager Kostiantyn Vlasenko. What they could not do, he said, was tell when he was actually under stress. On a vacation in the mountains of western Ukraine, that gap turned into a clear product idea, and the app he went on to build was Respiro.